**The six vault operations in the Managed Agents API**

CreateVault, ListVaults, GetVault, UpdateVault, DeleteVault and ArchiveVault make up the vault operations in the Claude Managed Agents API (beta). They act on the vault, the container in which Anthropic manages credentials for a developer. The secrets inside a vault have a separate set of credential operations.

```
POST   /v1/vaults                     CreateVault
GET    /v1/vaults                     ListVaults
GET    /v1/vaults/{vault_id}          GetVault
POST   /v1/vaults/{vault_id}          UpdateVault
DELETE /v1/vaults/{vault_id}          DeleteVault
POST   /v1/vaults/{vault_id}/archive  ArchiveVault
```